**Two tracing choices in one Python constructor call**

Choosing the OpenTelemetry tracer provider (the object that creates spans) and capturing prompt and response content can both happen when you build an Anthropic Python SDK client. The provider goes under the top-level key `tracer_provider`, content capture goes under `traces`, and the argument that holds both is `open_telemetry`. A client built this way no longer follows any `ANTHROPIC_OPEN_TELEMETRY*` environment variable, so put each non-default setting that you need in the argument.

```python
from anthropic import Anthropic
from opentelemetry.sdk.trace import TracerProvider

provider = TracerProvider()
client = Anthropic(
    open_telemetry={"tracer_provider": provider, "traces": {"content_mode": "content"}}
)
```